**Q: I'm new to all this. I saw "the advisor strategy" mentioned for Anthropic's "Getting more out of the Claude Platform" talk and assumed it was one of the tricks for keeping an agent's context small. Is that right?**

No, the session gives it a different role. The Code with Claude session "Getting more out of the Claude Platform" presents the advisor strategy as a cost-effective way to boost an agent's intelligence. Its description says viewers will "use the advisor strategy for a cost-effective intelligence boost." The techniques it names for keeping context lean in long-running agents are tool search, programmatic tool calling and compaction. Of the session's three stated aims (cut cost, manage context, boost intelligence), the advisor strategy is the technique that the description ties to intelligence.